**Q: How did Wiz get Claude to fix bugs in customer files that it wasn't allowed to see?**

Wiz engineer Liron Levin developed a technique that his team calls "polymorphic zero-knowledge debugging." Anthropic's Wiz customer story describes three steps, used on the Go PDF library that Wiz had migrated from Python:

1. Levin asked Claude Code to generate a diagnostic tool that extracts only structural, non-sensitive information about a problematic file.
2. He ran that tool in a secure sandbox environment.
3. He fed the redacted output back to Claude.

Over five to ten iterations per file, Claude identified and fixed bugs without ever seeing customer data, which had to remain on-premises. The team resolved 20 to 30 distinct issues this way.